# Runbook: turning on and verifying the services for Claude Models on Google Cloud (Anthropic managed)

Use this runbook for each Google Cloud project that will call Claude Models on Google Cloud (Anthropic managed), the Anthropic-run Claude API. A project needs enabling only once. Substitute your project ID for `my-project-id`.

**1. Enable both services with the gcloud CLI.**

```bash
gcloud services enable claude.googleapis.com \
  anthropic-managed-claude.cloudpartnerservices.goog \
  --project=my-project-id
```

The first name serves the API and defines the IAM permissions, and calls fail when it is missing. The second is the Google Cloud Marketplace service that ties the project's usage to your subscription. The Claude page in the Google Cloud console and **APIs & Services** can enable the same pair.

**2. If the command can't find `anthropic-managed-claude.cloudpartnerservices.goog`,** run it again as the account that completed the Marketplace purchase. The alternative is to contact your Anthropic account representative.

**3. Confirm the result.**

```bash
gcloud services list --enabled --project=my-project-id
```

Both service names should be in the output.

**4. If the first API call later returns a permission error,** make two checks:

- `claude.googleapis.com` is enabled on the project that the call targets.
- The caller holds `roles/claude.user` or `roles/claude.admin` on that same project.

When both checks pass and the service or the role grant is new, wait briefly and retry, because either change can take a moment to apply.